Hannah generates long product reports and has named a backup model for the times her first choice declines. She wants the backup attempt to produce shorter output, without lowering the limit on the main request.

Each entry in the `fallbacks` array of the beta Claude Messages API can carry its own settings. `fallbacks` is the opt-in server-side retry on substitute models after a policy decline. An entry has a `model` plus optional `max_tokens`, `output_config`, `speed` and `thinking` fields that apply to that attempt.

```json
{
  "max_tokens": 8000,
  "fallbacks": [
    {"model": "SUBSTITUTE_MODEL", "max_tokens": 2000}
  ]
}
```

Here the entry's `max_tokens` of 2000 is used in place of the request's 8000 for the fallback attempt. If Hannah leaves the field out or sets it to `null`, the attempt uses the request's `max_tokens`. A fallback list returns a 400 error on models that don't support fallbacks.